Before choosing how to register, an MCP client needs to find out what the authorization server accepts. To see whether it can use an HTTPS URL as its client ID through a Client ID Metadata Document, the client looks for `client_id_metadata_document_supported`. To see whether the deprecated Dynamic Client Registration fallback is possible, it looks for `registration_endpoint`. In the Model Context Protocol (MCP) specification version 2026-07-28, both properties are found in the server's OAuth Authorization Server Metadata.